**Q: Where should I look for connector usage per user in List User Activity: `chat` or `sessions`? Both have values.**

Look in both. They are the two objects inside `chat_cowork_unified_metrics` in the Claude Enterprise Analytics API. With the session rule introduced on November 20, 2026, messages counted in `chat` before the day's session started and in `sessions` afterward. In most chats, `connectors_used_count` and `distinct_connectors_used_count` were split the same way.

A session started when Claude first successfully ran a Bash command, created a file, or edited a file that UTC day. Totals could shift as the change gradually reached chats: `message_count` could be higher or lower in each object, and each connector count could be higher or lower when added across both.